**Why today's artifact counts are missing and yesterday's may change**

A request for a very recent day of artifact activity can fail with an error that states the most recent day on offer, so the caller can retry with that date. Numbers fetched for a given day can also shift by a few percent when fetched again over the next days. Both behaviors belong to the Claude API's Get Artifact Activity endpoint, `/v1/organizations/analytics/artifacts`, whose data usually trails by one day, with the delay differing from query to query.